**I'm new to this. I'm trying to use our own bucket with the Claude API and keep seeing `grant_required`. Can I fix that by changing my request?**

The fix lies with Anthropic, because this error is about approval. The Claude API's beta External Storage feature lets an organization register a bucket from its own cloud account, and `grant_required` (HTTP 400) tells you that Anthropic has not approved its use. The missing approval can be at one of three levels: the organization, the Workspace, or, when the storage is bound to a user profile, that user profile. In every case the remedy is to contact your Anthropic account team.